# Runbook: rechecking Anthropic-provided tools when you change Claude models

Use this procedure when a Claude API application moves to a different model. Model support for an Anthropic-provided tool varies by tool and by tool version, so a working `tools` array needs review.

1. **List every `type` string.** Most end in a `_YYYYMMDD` version. An old date alone is no reason to change, because Anthropic keeps older versions available for existing integrations. New versions appear when behavior, schema or model support changes, and they relate to older ones as capability-keyed versions, model-keyed versions, variants, legacy versions or successors.

2. **Confirm support for each tool and version.** For web search and code execution, your code can use the Models API to check whether the model accepts them.

3. **Swap the text editor if needed.** It is model-keyed. A move from an earlier model to a Claude 4 or later model means replacing `text_editor_20250124` with `text_editor_20250728`. Neither needs a beta header.

4. **Review computer use.** The beta `computer_20251124` and `computer_20250124` are available on the models listed for them. Their stable successor is `computer_toolset_20260801`, which needs no header. Like `browser_toolset_20260801`, the first browser use version, it is a client toolset for the Messages API and is not currently an agent tool in Claude Managed Agents, which supplies its own built-in agent toolset, MCP toolsets and custom tools.

5. **Match beta headers to the final list.** Only these tools need one:
   - `advisor_20260301`: `advisor-tool-2026-03-01`
   - `mcp_toolset`: an `mcp-client-*` header that your platform accepts
   - `computer_20251124`: `computer-use-2025-11-24`
   - `computer_20250124`: `computer-use-2025-01-24`